# California and New York Compared in the employment-legal Jurisdiction Table

The core output of the cold-start-interview skill, part of the employment-legal plugin in Anthropic's claude-for-legal repository, is a jurisdiction table. It has one row for each state or country in the company's footprint, the set of places where it has employees. Its three columns are Jurisdiction, Special rules and Auto-escalate. The skill shows two filled-in rows, and they differ in useful ways.

| Point | California row | New York row |
|---|---|---|
| Final pay | Due on the last day, or within 72 hours if the employee quits without notice | Next regular payday |
| Other special rules | No non-competes; meal/rest break penalties; PAGA exposure | Pay transparency in postings; NYC has separate rules |
| Auto-escalate | Any termination; any restrictive covenant | Exec hires (pay transparency) |

Final pay is the one topic that both rows address, and the timing differs. California ties it to the last day of work, with the 72-hour variant for an employee who leaves without giving notice, whereas New York allows it to wait until the next regular payday.

Escalation is broader for California. Every termination and every restrictive covenant there is escalated automatically. New York's trigger is narrower and sits on the hiring side: executive hires are escalated, with pay transparency given as the reason. The New York row also notes a layer below the state level, since NYC has rules of its own.

After the practice profile is written, the skill singles out one row for the user with the line "Here's your jurisdiction table. The California row is the one to double-check." The plugin's README states that every output is a draft for attorney review, not a legal conclusion.